At a real estate agency, two agents give Claude the same web task. For Yusuf it starts working in his Chrome tab, while for Dana it opens a panel inside the desktop app. Their office manager assumes one of them was set up wrong.

Both are behaving as designed. When a Team or Enterprise organization turns on both the built-in browser, which runs in the Claude Desktop side panel, and the Claude in Chrome extension, which works in the page already open in Chrome, each person gets a starting default. Anyone already using Claude in Chrome keeps it, as Yusuf did. Everyone else begins with the built-in browser, as Dana did. Neither default is fixed: each user can choose which browser Claude opens first through the **Preferred browser** option in their own settings.